**Q: I assume the claude-for-legal corporate-legal plugin has matter workspaces turned on out of the box, since it ships with a skill for them. Correct?**

No, the default state is off. Matter workspaces keep one client's context apart from another's, and in-house users with a single client work from practice-level context only, so they have no use for the separation. The feature gets turned on in one of two ways. It is enabled at cold-start, the plugin's first-run interview, for users in private practice. It can also be enabled by editing the `## Matter workspaces` section in the practice-level CLAUDE.md, the file that holds the practice profile.